**Q: I'm on a Max plan. I assume I need to find a toggle and enable Cowork's browser before Claude will use it?**

No toggle is needed. On Pro, Max, Ultra, and Team plans, Claude Cowork's built-in browser is on by default once the rollout reaches you; Anthropic said on August 26, 2026 that the rollout would take place over the coming week. Give Claude a task that involves a website in the Claude desktop app, and the browser opens on its own in the side panel. One exception applies to which browser Claude picks: if you already use the Claude in Chrome extension, it stays your default until you switch in Settings → Cowork → Preferred browser.